`countersignatory_register_interest` records demand for Countersignatory markets that are not yet live. On Countersignatory, a Claude marketplace plugin for buying human judgments, those markets are Consensus of 3 or 5, named-expert Countersign, and notarisation. Each of them can be quoted, meaning an agent can get a price, but none of them can be bought yet.